**The tau2-bench one-task smoke test**

The smoke test in the τ-bench setup guide of Anthropic's "Picking the Right Model" workshop is a cheap, one-task run that verifies the wiring before the workshop:

```bash
tau2 run \
  --domain airline \
  --agent-llm anthropic/claude-haiku-4-5 \
  --user-llm anthropic/claude-haiku-4-5 \
  --num-tasks 1 \
  --num-trials 1
```

It uses `anthropic/claude-haiku-4-5` for both the agent and the simulated user in the `airline` domain. The run takes 1-2 minutes and may sit quietly while the two exchange turns.